**curl for a session resource?**

*Need a copy-paste command to fetch one Managed Agents session resource straight from the Claude API. No SDK.*

Set `SESSION_ID`, `RESOURCE_ID` and `ANTHROPIC_API_KEY` in your shell, then call the beta Get Session Resource endpoint:

```bash
curl https://api.anthropic.com/v1/sessions/$SESSION_ID/resources/$RESOURCE_ID \
    -H 'anthropic-version: 2026-10-21' \
    -H 'anthropic-beta: managed-agents-2026-04-01' \
    -H "Authorization: Bearer $ANTHROPIC_API_KEY"
```

It is a GET request with no body. Your API key travels as a bearer token in the `Authorization` header, which uses double quotes so that the shell expands the variable. This form targets `api.anthropic.com`; Claude Platform on AWS and Google Cloud (Anthropic managed) use different URLs and credentials.